# The `content` field of an input message

`content` is the field of a Claude API input message that carries what the `user` or `assistant` said. It accepts two forms: a single string, or an array of content blocks in which each block has a specific `type`. The string form is shorthand for an array holding one block of type `"text"`, so these two messages are equivalent:

```json
{"role": "user", "content": "Hello, Claude"}
```

```json
{"role": "user", "content": [{"type": "text", "text": "Hello, Claude"}]}
```